At a furniture retailer, staff request changes to internal tools through a one-line box, and a coding agent on Claude Opus 4.8 carries them out. The developer recently removed most mid-task check-ins, and now needs another way to tell the agent what people want.

The place for that information is the first human turn, meaning the opening user message. When a product limits user interactions, that message should give the task, the intent and the relevant constraints, clearly and accurately. A form with three fields could assemble it:

```text
Task: add a CSV export button to the returns report.
Intent: warehouse leads want to sort returns in a spreadsheet.
Constraints: keep the current columns and add no new dependencies.
```

Claude Opus 4.8 is more autonomous than prior models, so this pattern suits it. A well-specified opening can help maximize autonomy and intelligence while minimizing the extra tokens spent after user turns.